`bedrock_mantle::ClientBuilder` constructs the Rust SDK client for Claude in Amazon Bedrock, the Messages API on the `bedrock-mantle` endpoint. It comes from `anthropic::platforms::bedrock_mantle`. The chain `from_env()`, `.region("us-east-1")` and `.build()?` yields the client. `MessageCreateParams::new` then takes the model ID, the messages and the token limit in that order, and `message.text()` reads the reply from Claude Opus 5.5.

```rust
use anthropic::{
    platforms::bedrock_mantle,
    types::messages::{MessageCreateParams, MessageParam},
};

let client = bedrock_mantle::ClientBuilder::from_env()
    .region("us-east-1")
    .build()?;

let question = MessageParam::user("Hello, Claude");
let params = MessageCreateParams::new("anthropic.claude-opus-5-5", [question], 1024);
let message = client.messages().create(params).await?;
println!("{}", message.text());
```